The `Me` context guide in the partner-built Common Room plugin covers the case where a user asks about an account that is not in their segments. A user's segments are the ones returned by Common Room's `Me` object and shown in the product's "My Segments" tab. For such an account, the guide tells Claude to note: "This account doesn't appear to be in your segments — would you still like me to research it?"